**Q: For Claude Cookbooks PRs, will the `model-check` review suggest a model name with the date on the end, or the short form?**

The short form. The `model-check` command in anthropics/claude-cookbooks tells Claude to suggest the non-dated alias, a model name with no date suffix, and never a dated ID. Its two examples show the difference:

- Non-dated alias, the kind Claude suggests: `claude-sonnet-5-5`
- Dated ID, the kind Claude never suggests: `claude-sonnet-4-5-20250929`

This rule is the fourth of the command's checks on Claude model usage in a pull request's changed files. When the review proposes a replacement for an older model reference, the proposed name takes the non-dated form.